Not every Linked billing app was set up with today's billing scope, because some were registered in the Claude Console before `billing:attribution` was introduced. Linked billing, in beta as part of Claude Platform OAuth, charges a product's Claude usage to each customer's own Claude organization. An app from that earlier period can still hold a deprecated scope with special rules about how it is requested and removed. That scope has an `org:` prefix and an underscore in its name: `org:billing_attribution`.